During code review at a car-rental company, someone spots two pull requests that both make Claude skip its reasoning. One covers an autocomplete for pickup locations, with timings attached. The other moves an older damage-note formatter whose tests all ran with no reasoning step. The reviewer asks whether either is justified.

Both match the cases for turning off thinking on the Claude Messages API. The first case is a short task that measurement shows is still too slow at `low` effort, so the autocomplete qualifies if its timings were taken at `low`. The second is code built and tested with no thinking, and it holds until that code can be tested again.

Each request sets `thinking.type` to the value its model accepts, for example `"disabled"` on Claude Haiku 5.5 at `high` effort or lower. A pull request that only wants faster or cheaper responses should lower effort instead.